An operations director is planning the rollout of an AI coding tool and wants a reference point for how far such a tool had spread at another company. Brex offers one dated snapshot. As of Anthropic's October 30, 2025 article on Brex, Claude Code, Anthropic's agentic coding solution, had seen 50% adoption across the org. Sumeet Marwaha, Brex's Head of Data & Analytics, hoped to reach 100% adoption by month's end. When the director cites these numbers, she should keep them distinct: 50% was the adoption reported at the time, while 100% was Marwaha's hope and not a reported result.